**What a Claude Managed Agents session remembers between interactions**

A session in Claude Managed Agents (beta, header `managed-agents-2026-04-01`) is a stateful resource that outlives any single exchange. It carries two kinds of state, and they have different lifetimes.

The first kind is conversation history. A session holds on to it until you delete the session.

The second kind is sandbox state. The sandbox is the environment where the agent's files and installed packages live. Each time a session goes idle, meaning the agent has stopped and is waiting for input, the platform checkpoints the sandbox. That checkpoint captures the complete state: the filesystem, the installed packages and every file the agent created.

Sandbox state has a fixed life of 30 days, counted from the creation of the sandbox. Using the session does not move the deadline. Once the 30 days have passed, files, installed tools and the rest cannot be recovered, and resuming the session gives the agent a fresh sandbox. When a workflow relies on what the sandbox contains, have the agent write the important artifacts to outputs before the window closes.

Resuming takes an ordinary `user.message` event sent to the stored ID of the session. In Python, where `client` is the SDK client and `session` is the session created earlier:

```python
client.beta.sessions.events.send(
    session.id,
    events=[
        {
            "type": "user.message",
            "content": [
                {
                    "type": "text",
                    "text": "Now run the tests against the changes you made earlier.",
                },
            ],
        },
    ],
)
```

Within the 30-day window, the changes that this message refers to are in the checkpointed sandbox. Past the window, the conversation history still mentions them, but the sandbox files are gone.